**IP allowlisting: opening an artifact from an unlisted address**

IP allowlisting, which is available only on Claude Enterprise plans, determines what a member of the organization sees on opening an artifact. If the person's IP address isn't on the organization's allowlist of approved addresses, Claude shows an access-denied message instead of the artifact's content. Artifacts shared outside the organization aren't limited by the allowlist.